Developers who want evidence before adding a vector database to a Claude classifier have one figure to consult: accuracy has been shown to reach 93 percent, up from 71 percent. The method behind that result searches a collection of examples by similarity and pulls the ones that best match each query. For a detailed walkthrough, see Anthropic's classification recipe at https://platform.claude.com/cookbook/capabilities-classification-guide.